**Glossary: preserved thinking on the Claude API**

These terms apply to models with preserved thinking, for example Claude Fable 5.2, Opus 5.5 and Claude Haiku 5.5.

**Signature.** The `signature` on a `thinking` block. It records the model that wrote the block and the conversation leading up to it: the top-level `system` prompt, the set of `tools` and every earlier message.

**Conversation match.** The comparison made when a transcript returns to the API. The record is recomputed from the incoming request and has to agree with the signature.

**Model check.** A distinct test of whether the current model can read a given block at all. It matters when a conversation moves from one model to another midway.

**`drop_block` and `error`.** The two outcomes of rewriting earlier turns between requests. The first discards the reasoning after the edit point, and the second fails the request.

**`migrate`.** The `/claude-api` skill subcommand that explains the check and lists the append-only form of each kind of edit.

**`/claude-api preserved-thinking-migration`.** The executable counterpart, meant for a harness (request-building code) that already exists. It scans for the edits that this harness makes, proves them with the API's own response, fixes them one at a time and measures again.

**Break profile.** One of that workflow's two deliverables. The other is the set of changes.

**`hillclimb`.** The `/claude-api` subcommand that supplies an improvement loop. Once a project has an eval, the fixes can run through it with the drop count as the metric: one change per round, measured, then kept or reverted.